**Skill or command for something users run by name in Claude Code?**

For new plugin work that a user should run by name, write a skill: it is invoked by name and its directory can hold supporting files next to `SKILL.md`. Existing files that are being moved from `.claude/commands/` into a Claude Code plugin have a different home, the plugin's `commands/` folder. Each of those is one Markdown file in the older format that skills have superseded, and that format is called a command.